The operations lead at a marketing agency, Ingrid, wants her in-house agent to know 20 different playbooks, from campaign briefs to invoice checks. Her developer objects that stuffing all 20 into every conversation would bloat the prompt before anyone types a word.

Agent Skills, the open standard in which each skill is a directory with a `SKILL.md` file, avoids that cost through progressive disclosure, which loads content in three tiers. At session start the model sees only a catalog of names and descriptions, about 50-100 tokens per skill. Full instructions load when a skill is activated.

The base context stays small, and specialized knowledge arrives on demand. An agent with 20 installed skills does not pay for 20 full instruction sets upfront. If a conversation uses only the invoice skill, that is the only instruction set Ingrid's agent loads.